**Which Claude models drop earlier thinking, and when exactly does it happen?**

Claude Haiku 4.5 does so by default. The same goes for Claude Sonnet 4.5, Claude Opus 4.1, Claude Opus 4 and Claude Sonnet 4, on platforms that still serve them. These models hold on only to the thinking blocks (the reasoning parts of a response) from the turn in progress.

The trigger is a user message that isn't a tool result. While you're returning tool results, the turn continues and its thinking stays in the context. As soon as you send an ordinary user message, such as a follow-up question, the earlier blocks are stripped and the Claude API handles the request as though they had never been included.